Between one failed attempt and the next, the Anthropic PHP SDK waits before it contacts the Claude API again. The length of that gap has two possible origins. One is the SDK's own short exponential backoff, a schedule in which each delay is longer than the one before it. The other is a duration stated in the response itself, which the SDK uses when it is given; that value arrives in the `retry-after` header.